**Adspirer Marketing Analytics & Attribution: an overview**

Adspirer Marketing Analytics & Attribution is a plugin in the Claude marketplace. Its listing describes it as a read-only marketing analytics agent that brings reporting and attribution from every channel an advertiser uses into one view. Attribution means assigning credit for a conversion, such as a sale or a sign-up, to the channel that produced it. Users get this reporting by asking questions in conversation rather than by assembling figures from separate dashboards.

Two groups of data feed the answers. The advertising group consists of Google Ads, Microsoft Advertising (Bing Ads), Meta Ads (Facebook and Instagram), TikTok Ads, LinkedIn Ads, Amazon Ads, ChatGPT Ads and Walmart Connect. The measurement group consists of three Google products: Google Analytics (GA4), Google Search Console and Google Tag Manager.

The listing invites users to ask what happened and why, and it names the questions that the plugin answers. One is blended ROAS, the return on ad spend measured across channels together. Another is cost per acquisition, broken out by campaign. The plugin also reports spend pacing against budget, shows week-over-week and month-over-month trends, and addresses which channel actually drove a conversion.

A firm limit applies to all of this work. The plugin is "read-only by design": it can read and analyze advertising and analytics data, but it cannot create, modify, pause or spend anything. An advertiser who wants to act on a finding by changing a campaign is directed by the listing to Adspirer Search Ads, Social Ads or Retail Media Ads, which handle campaign execution.